While reviewing customer records in the Claude API, a platform administrator at a developer tools company finds one that was set up with the wrong kind of access. It says `application`, and her team meant `passthrough`. She wants to fix that value without disturbing the customer's name or notes.

These records are user profiles, which describe the entities a platform serves. The beta Update User Profile endpoint, `POST /v1/user_profiles/{user_profile_id}`, has an optional `access_type` body parameter that accepts `"application"`, `"passthrough"` or null. When the parameter is present, it replaces the stored access type:

```bash
curl https://api.anthropic.com/v1/user_profiles/$USER_PROFILE_ID \
    -H 'Content-Type: application/json' \
    -H 'anthropic-version: 2026-10-21' \
    -H "Authorization: Bearer $ANTHROPIC_API_KEY" \
    -d '{"access_type": "passthrough"}'
```

On later updates to other fields she can omit `access_type`, and the stored access type will stay unchanged.